**Not building round 5 on a failed round 4**

New edits layered over a bad edit inherit its damage, so a failed change to a Claude-powered app is removed ahead of the following round. Suppose round 4 of a `/claude-api hillclimb` run improved only the train split, the cases the analyzer read, and left test unimproved. That is overfitting, and round 5 should come from another angle. A round 4 that got worse even on train is also thrown out. Both situations end in the same action, a revert.